**AWS SigV4 secret values for the self-hosted Agent Proxy**

An AWS SigV4 secret value for Claude Code's self-hosted Agent Proxy is the whole credential as one line of JSON. It contains `access_key_id` and `secret_access_key`, plus `session_token` if the credential has one. A SigV4 credential that contains a secret reference (a `secret:<id>` pointer to an entry in the proxy's secrets file) saves no session token, so any session token belongs in this JSON.

```json
{"access_key_id":"<id>","secret_access_key":"<key>","session_token":"<token>"}
```